**Q: We're dividing up duties in a runbook with a client that hosts its own EFS bucket. Whose column does "notice and answer Safety Cases" go in?**

Put it in the client's column. When a customer holds their own bucket under Enterprise Frontier Safeguards (EFS) on Claude Platform, Anthropic doesn't notify them of a Safety Case, and you, the platform, can't respond on their behalf.

That gives the customer two tasks. They set up alerts for new files in their bucket, and they answer a Safety Case with a response file. On Google Cloud Storage, the response file goes in the customer's own folders. Your task is to explain this before real traffic starts, along with the 7-day response period.